Anthropic's published outbound IP ranges include the two blocks that Inference hooks traffic comes from: `160.79.104.0/21` and `153.61.216.0/21`. Put these on the allowlist in front of your AI security server. The inbound ranges listed alongside them are the wrong choice, since they don't cover all of those addresses. Keep verifying signatures regardless, because other Anthropic egress traffic uses the same blocks. Inference hooks are available to Claude Enterprise organizations only.